**Three pods exiting, one bad session**

An insurance-quoting product runs dozens of sessions on self-hosted Claude Managed Agents on Kubernetes. One ended session is suspect, and several pods are shutting down at the same moment. The operator needs to tie each pod to a session before touching any of them.

Start by listing the sandbox pods with their nodes:

```bash
kubectl -n cma get pods -l anthropic.com/role=sandbox -o wide
```

For each pod that shows `Terminating`, print its session ID from the `fetch` container's logs, using that pod's name:

```bash
kubectl -n cma logs cma-sandbox-x7k2p -c fetch \
  | grep "assigned session"
```

If the output is empty, add `--previous` after `fetch` and run it again. A pod that still shows no ID should be treated as your session's. The matching matters because killing processes in another session's pod ends that session's work.